DeleteMemoryStore and ArchiveMemoryStore are separate operations in Claude Managed Agents (beta), and each retires a memory store (persistent, workspace-scoped memory) in its own way.

```
DELETE /v1/memory_stores/{memory_store_id}           # DeleteMemoryStore
POST   /v1/memory_stores/{memory_store_id}/archive   # ArchiveMemoryStore
```

The first deletes the store and the second archives it. Archiving is permanent, as the API has no unarchive operation.